**Reviewing your own Claude Code usage patterns**

To learn where your Claude Code sessions tend to go wrong, or to get suggestions for features you could try, ask for a usage report. The `/insights` command builds one in HTML from recent sessions on the current machine, and it also describes the projects you spend time in and your ways of using Claude Code. Cloud sessions can't run `/insights`, so start it from a session that isn't a cloud session.